The `invention-intake` skill in the ip-legal plugin of Anthropic's claude-for-legal repository looks for the clear cases at either end. Its obvious disqualifiers are an invention that is already on the market, one that was publicly disclosed two years ago, and one that is plainly an abstract idea. Its obvious go-aheads are a new mechanism, a technical advance, recent conception, and secret use. Everything in between needs a prior-art search and a registered practitioner's review.